A computer science student, Kwame, is finishing a class project that schedules study groups. His test user approved access, Zoom sent the browser back to his app with a short code, and now he is stuck on what to do with it.

That value is the auth code from Zoom's OAuth 2.0 flow, and the next step is exchanging it for an access token, the credential used to call APIs. The authentication reference in the partner-built Zoom plugin for Claude, in Anthropic's knowledge-work-plugins repository, shows the exchange as a POST to `https://zoom.us/oauth/token`:

```bash
curl -X POST "https://zoom.us/oauth/token" \
  -H "Authorization: Basic {base64(clientId:clientSecret)}" \
  -d "grant_type=authorization_code&code={authCode}&redirect_uri={redirectUri}"
```

The `Authorization` header is `Basic` followed by the base64 encoding of the client ID and client secret joined by a colon. The body sets `grant_type=authorization_code` and passes Kwame's code and redirect URI.